**Remote Control streaming in Claude Code 2.1.326**

Remote Control, the Claude Code feature that carries a session's replies to a phone or browser, gained streaming in version 2.1.326 on November 16, 2026. Replies began appearing on the phone or in the browser while they were being written. The improvement covered three kinds of session: those from `claude remote-control`, those in Claude Desktop, and those in VS Code.